**Q: We don't really save our PIAs or DPA reviews in one place yet. Does that leave the policy monitoring in the privacy-legal plugin with nothing to do?**

Only the crawl is left idle. In Anthropic's privacy-legal plugin (claude-for-legal repository), the policy-monitor skill still works in direct-query mode when no output folder path is given or outputs aren't saved anywhere yet. In that mode you ask it a question such as "we want to start doing X, does our policy cover it?"

The crawl sweep is the part that scans saved privacy impact assessments (PIAs), data processing agreement (DPA) reviews and triage results for signs that practice has drifted ahead of the written policy. It has nothing to scan until you start saving outputs.